To bring a newly authorized user into the app inside the Zoom client, the server redirects them to a deeplink, which is a link that opens the app there:

```javascript
res.redirect(deeplink.data.deeplink);
```

The link comes from a POST request whose body is `{ action: '' }` and whose `Authorization` header carries the access token as a Bearer token, obtained just before in the OAuth code exchange. The Zoom plugin's Hello World Zoom App sends that request to `https://api.zoom.us/v2/zoomapp/deeplink`.